About 1 minute is all that remains for reusing a cached prefix after a Claude API response has streamed for 4 minutes under the default 5-minute setting. The time spent generating was already deducted, since counting began when the request that wrote or read the entry started. An application that measures from the end of a long response will overestimate its window. The quantity being consumed is the prompt caching lifetime, or TTL.